`BrowserScrollToolUseBlock` shows the shape that browser tool use blocks follow in the Claude Messages API. Each has `type: "tool_use"`, an `id` matching `^[a-zA-Z0-9_-]+$`, a `caller`, an `input` specific to the tool, a `name`, and `toolset_name: "browser"`. The `caller`, of type `ToolUseCaller`, states which party invoked the call: the model directly, or a server tool on its behalf.

```
type: "tool_use"
id: string
caller: ToolUseCaller
input: BrowserScrollInput
name: "scroll"
toolset_name: "browser"
```